**`mail.host` and the error `the certificate is not valid for the configured host`**

`mail.host` names the mail server for a self-hosted Claude Managed Agents server, and its value has to be a name that appears on that mail server's certificate. When it isn't, the server log and the `check-mail` command show a message containing `the certificate is not valid for the configured host`. Set `mail.host` to one of the certificate's names, and restart the server.